**An old project label of ours gets refused with `tag_value_archived`. I assumed archiving only mattered for keys with a fixed set of choices. Wrong?**

Yes, archiving can affect open-ended keys too. In the Claude Admin API for project tags (beta, header `ce-project-tags-2026-10-09`), `tag_value_archived` is a `400` error that means the tag key takes any value, but the particular value you sent is archived on the list that the key keeps. Use another value for the project.

A key that takes only listed values reports this situation differently. There, a value that isn't active on the list returns `tag_value_not_on_list`, and an owner can restore the value if it's archived.